**`CLAUDE_CODE_DISABLE_MOUNTED_DRIVE_RM_PROMPT` and targets outside working directories**

`CLAUDE_CODE_DISABLE_MOUNTED_DRIVE_RM_PROMPT=1` turns off Claude Code's mounted drive prompt, the check on recursive `rm` commands aimed at paths like `/Volumes/USB/build`. It does not cover removals outside your working directories. In Manual mode with an allow rule for `rm`, running `rm -rf /Volumes/USB/other` from a session working in `/Volumes/USB/project` still asks for approval, though without the `Dangerous rm operation on mounted drive path` reason. Adding a directory that contains the target to the session ends that prompt.